**PDF forms: can Claude fill them out?**

Yes. Filling PDF forms is one of the things Claude can do with its file creation feature, which lets it work directly on spreadsheets, documents, presentations and PDFs. Give Claude the form, ask it to fill it in with your information, and provide context on how to answer. That context is the part you're responsible for: it tells Claude what to put in the fields and how you want the questions handled.

Claude then does the filling and returns the file to you. You can ask for changes, and when you're done iterating, click Download or open the file in Google Drive to finalize and share it.